Five minutes is how long Claude waits for an answer when it asks about a file during a scheduled task run in Claude Desktop on 3P; with no reply in that time, the file isn't exchanged. The question follows a tool call that the user allowed in the run and that sends or returns a file, and it's skipped if the approval prompt had shown the file already. This in-run approval for files exchanged with a managed MCP server needs version 20.10192.0 or later and a user at the computer. It works with any value of `mcpScheduledTaskApprovalLifetimeDays`.